**`budget_reached` caused by an unpriced model**

The `stop_reason` value `budget_reached` in Claude Managed Agents (beta) can appear for a reason other than spend hitting the cap. When a budgeted session's usage comes to include a model that has no list price, the budget loses the ability to measure spend, and the session can pause with that stop reason. In this state, an attempt to change the budget is rejected. Removing it resumes the session, shown here with the Python SDK:

```python
unbudgeted_session = client.beta.sessions.update(session.id, budget=None)
```